**Q: I want to test my Claude app properly. Does the `claude-api` skill have something for that, or will it just write me a testing guide?**

It has a command for this: `/claude-api build-eval`, which builds an eval for a Claude-powered application. An eval is a set of inputs, a way to run your app on each one, and a way to grade the outputs. The command works as an interview. Claude asks you questions, proposes choices, and gets your approval on the inputs and the grading method. The goal is a runnable eval that you trust. A write-up about evals is explicitly not the goal, so expect something you can execute against your app, usually a plain Python script.